**Q: I'm new to administering Claude. What has to be in place at the organization level before I can let team leads run smart reports?**

Two organization-level conditions must be met before you delegate access to smart reports, the feature that shows how your organization uses Claude. First, the organization has to be on a Claude Enterprise plan. Second, "Smart reports" has to be turned on, and that setting is in **Organization settings > Capabilities > Analytics**.

The plan alone may not be sufficient, since smart reports aren't available with customer-managed encryption keys (CMEK), a HIPAA configuration, or a hybrid deployment, nor for Claude Code when the organization uses zero data retention. Separately, each team lead you add must be on the **Custom roles** access level.